In a trip-booking agent built on Claude Sonnet 5.5, travelers can type while searches are running. The code passes such remarks along as a system message straight after the search results, and the agent sometimes carries on as if nothing was said.

Claude Sonnet 5.5 and Claude Haiku 5.5 are trained to resist prompt injection through tool results. They can therefore treat a system message placed right after a tool result as untrusted text and ignore it. The traveler's words belong in a `text` block appended after the last `tool_result`, in the same `user` message:

```json
{
  "role": "user",
  "content": [
    {"type": "tool_result", "tool_use_id": "flight_search_1", "content": "3 flights found"},
    {"type": "text", "text": "Morning departures only, please."}
  ]
}
```

If the message holds several tool results, the text goes after all of them. This placement is append-only, so it does not affect the check on Claude's earlier thinking blocks.